**We run staging and production MCP servers on one host, with staging on a custom port. One vault credential should cover both since the hostname is the same, correct?**

No, the hostname alone isn't enough. In Claude Managed Agents, a vault credential for an MCP (Model Context Protocol) server is keyed by `mcp_server_url`, and the match fails when the URL differs by a non-default port, in path or in subdomain. Only scheme and host casing, default ports and trailing slashes are normalized away. A credential stored for the production URL therefore won't match staging on its custom port, and staging needs a credential with its own URL.

Watch for how this fails: when no credential matches, the connection is still attempted, just unauthenticated. Your staging server would receive requests with no token.